Requests to the Claude API that repeat the same prompt content can become up to 90 percent cheaper, with latency cut by as much as 80 percent, when that content is cached and reused. The feature responsible is prompt caching. Since January 15, 2025, setting a cache breakpoint causes the API to read automatically from your longest previously cached prompt prefix.